**An invitation is the route to the research preview**

Being an invited customer is the condition for using the research preview model on Claude Models on Google Cloud (Google managed). That model is Claude Mythos Preview. A developer working on Google Cloud's Agent Platform who wants to learn more about it can turn to Project Glasswing, whose page is https://anthropic.com/glasswing.